Lena is writing a dashboard that explains to colleagues why one of their MCP servers was left out of an automated Claude Code run. Her draft guesses the cause by searching the error text for keywords.

There is a field meant for this. In the `stream-json` output of a non-interactive `claude -p` run, the `system/init` event includes `mcp_server_errors` when `--mcp-config` entries are skipped by config validation. Each entry has `name`, `type`, and `message`. The `type` is a skip category such as:

* `unknown_type`
* `url_missing_type`
* `invalid_config`
* `reserved_name`

These are examples rather than a closed list. Lena can branch on `type` for the categories she knows, and she should treat any value she doesn't recognize as a generic skip, so her dashboard still shows the server as left out instead of raising an error.